Before the `code` key was recommended, a Claude apps gateway policy could offer its `cli` settings to the Code tab of Claude Desktop through a separate switch. That switch has no effect for Claude Desktop connecting via `bootstrapUrl`. It also shouldn't survive a migration: the edit that renames `cli` blocks to `code` should delete it at the same time. The legacy switch is written `serve_to_desktop: true`.